A hobbyist who runs an online chess club wants a small Windows program in C++ that enters a video session on its own. She has the pieces but does not know what order they go in.

The Session Join Pattern example in the partner-built Zoom plugin's Windows Video SDK skill, kept in the anthropics/knowledge-work-plugins repository, gives the order for the Zoom Video SDK:

1. Initialize the SDK.
2. Add the delegate, the object that receives the SDK's event callbacks.
3. Join with `audioOption.connect = false`.
4. Run the Windows message loop.
5. Connect audio in the `onSessionJoin` callback.

The example gives reasons for two of these steps. A delegate added after joining misses callbacks, and without the message loop callbacks never fire. Audio is connected last, once `onSessionJoin` reports that the session has been joined.